# Working out the order of updates when agents list other agents

An agent in Claude Managed Agents (beta) can list other agents, and that list keeps referencing a particular version of each listed agent. Every update gives an agent a new version, so a model migration has a natural order: start with the agent whose model changes and work outward through whatever refers to it.

Suppose `translator` uses a model that is about to be retired. `editor` lists `translator`, and `publisher` lists `editor`. A scheduled deployment runs `publisher`, and a web service creates `editor` sessions with a version pin.

1. **Update `translator`** to the new model. Nothing else has moved yet: pins, scheduled deployments and listing agents keep the old version.
2. **Update `editor`** so that its list references the new `translator` version. Skipping this means that creating an `editor` session returns a 400 error after retirement, even if `editor`'s own model is supported.
3. **Repin the web service.** Step 2 gave `editor` a new version, and the pin still names the previous one.
4. **Update `publisher`** so that its list references the new `editor` version. Now `publisher` has a new version as well.
5. **Move the scheduled deployment** to the new `publisher` version. A deployment left on a retired model fails its next scheduled run and stops starting sessions.
6. **Search the code for model overrides** at session creation, and set the new model and its settings there.

Check each agent's advisor, the second model an agent may consult, along the way. Session creation also returns a 400 error when an agent version's advisor model is retired. Parts of this sequence differ on Amazon Bedrock.